**Choosing a provider or model for Claude Desktop sessions by environment variable**

An administrator who wants to pick the provider or the session's model for Claude Desktop users can't do so with environment variables delivered through managed settings. The limit covers local, SSH, WSL and Cowork sessions, and it also covers the variable `CLAUDE_CODE_DISABLE_FEATURE_FLAGS`. The setting it applies to is the managed `env` key. A separate managed key, `model`, sets a starting model ID for new local sessions.